Before Rust code can talk to Claude on a cloud provider, two things need to be in place. First, the Cargo feature for that platform has to be enabled with `cargo add anthropic --features <feature>`, choosing from `bedrock`, `aws`, `vertex`, `google-cloud` and `foundry`. Second, the code has to import the matching module. The Anthropic Rust SDK (beta) provides a separate client per cloud platform, and all of those modules live under one path, `anthropic::platforms`. A Microsoft Foundry project, for instance, turns on the `foundry` feature and imports the `foundry` module from there.